Lars wrote a helper that picks a workspace's rate limit with a branch: use the custom number if one exists, otherwise fall back to the company-wide number. A reviewer asks whether the branch is needed.

The Claude API already resolves this in the List Workspace Rate Limits response. Each item in an entry's `limits` array is a WorkspaceRateLimitValue, and its `value` field is the workspace's value for that limiter type. When `source.type` is `workspace`, `value` is the workspace-level override. Otherwise it is the organization's value, and `value` then equals `org_limit`, as in this item with example numbers:

```json
{
  "org_limit": 200,
  "source": { "type": "organization" },
  "type": "requests_per_minute",
  "value": 200
}
```

Lars can delete the branch and read `value` in both cases. Items with an `organization` source appear only when the request sets `include_inherited=true`, so his helper has to send that parameter.